# Questions and answers: MCP tool call timeouts in Claude Desktop on 3P

**What limit applies if nothing is configured?**
In Claude Desktop on 3P (third-party deployments), the managed-configuration key is `mcpToolTimeoutSec`. While it is unset, an MCP tool call in the Claude tab times out after 180 seconds, and a call in Code has no timeout. On the device, forms, approvals and transfers for servers in `managedMcpServers` are left out of the count, up to an hour for one call.

**Can a call end for another reason?**
Yes. With the key unset, calls to local servers that a user added also end once 30 minutes pass without progress.

**What values does the key accept?**
It takes an integer number of seconds between 60 and 3,600 and is available since version 1.37937.0. The value is a limit on each call.

**Is setting it to 180 the same as leaving it alone?**
No. A set value counts forms, file approvals and transfers, so 180 is tighter than the default. It also applies in Code, which otherwise has no limit.

**How does one slow server get its own limit?**
Put `toolTimeoutSec` on that server's entry instead of changing the global key.

**Does a larger value give the shell tool more time?**
The Claude tab's shell tool is capped at 600 seconds. `mcpToolTimeoutSec` can only lower that cap: a value of 300 limits the shell tool to 300 seconds, while a value of 1,200 leaves it at 600.